"Never start a call twice" is a rule for every Claude Managed Agents client (beta) that executes tools, including those written with the C# SDK. The session's event history can't enforce it. In the history, a call without a result looks like it's waiting, and that holds both for a call that never ran and for one that ran but whose result failed to send. A client therefore needs its own record of the calls it has started, kept in storage that outlives the client.